# Scenario: running Claude Code on a remote Linux machine over SSH

Marco keeps his repositories on a Linux development server and connects from a laptop. He wants Claude Code, the coding agent, to run where the code is.

He installs it with the command for macOS and Linux and starts it from a repo:

```
curl -fsSL https://claude.ai/install.sh | bash
claude
```

Other systems have their own commands: `irm https://claude.ai/install.ps1 | iex` in Windows PowerShell, `brew install --cask claude-code` for Homebrew and `winget install Anthropic.ClaudeCode` for WinGet.

The first obstacle is login, which uses a browser, and his browser is on the laptop. At the login prompt he presses `c` to copy the auth URL, opens that URL locally and pastes the resulting code back into the SSH terminal. The same steps help whenever login opens a browser on the wrong machine.

The second obstacle arrives right after login: a 400 error that reads "organization disabled". His account has access, so the cause is elsewhere. An old `ANTHROPIC_API_KEY` environment variable in his shell profile is overriding the login. He unsets it, removes the line from the profile and restarts. The `/status` command then confirms which auth is active.

The next morning he wants to pick up yesterday's work. Two flags bring a session back:

```
claude --continue   # resumes the most recent session
claude --resume     # opens a list to pick from
```

Sessions are stored locally per project directory, so Marco runs these commands on the server, inside the same repo where he worked the day before.